An internal prompt playground at a game studio shows designers what each Claude model can handle. The developer typed the numbers into a constants file by hand, including a 1M-token context window and 128K maximum output for Claude Opus 5, and she has to recheck that file whenever the studio adds a model.

The Models API on Claude Platform covers this need. It lets developers query a model's limits and capabilities programmatically, and that includes Claude Opus 5, whose Claude API model ID is `claude-opus-5`.

She can have the playground ask the Models API about Claude Opus 5 and display the limits and capabilities it reports, in place of the values she copied over. The information then comes from the platform through code, and the hand-kept entry for that model is no longer the thing designers depend on.